Before sharing the results of a Claude Security plugin scan from Claude Code, a user should look over the files, because credential redaction is not guaranteed. An agent makes a best-effort pass after the files are written, putting `[REDACTED]` in place of any credential value it finds in the report, the JSONL output and the SARIF log. The scan tells the user when that pass fails or leaves a file it could not clean. Separately, the JSONL and SARIF outputs identify a hard-coded credential finding by file, line and symbol, without quoting the line of code.